A Python chess-coaching app turns game commentary into objects with `client.messages.parse()` and sees two odd failures: an exception that looks like its own validation bug, and a result that is simply `None`. On models later than Claude 5.5, both can be `schema_enforcement_failed`, the stop reason for a structured outputs response that misses its schema.

If the JSON is cut short, `parse()` raises `pydantic.ValidationError` in Python or `AnthropicError` in TypeScript, and the error doesn't name the stop reason. If `content` has no `text` block, `parsed_output` is `None` in Python and `null` in TypeScript. The app can keep `parse()`, catch the error, and check the stop reason before reading `parsed_output`. Alternatively, it can call `client.messages.create()`, inspect `stop_reason` itself, and parse only at `end_turn`.